**Q: What can kick off a Claude Code cloud scheduled task?**

Three trigger types are supported:

- **Schedule**: the task runs on a recurring cadence like hourly, nightly, or weekly, or once at a specific future time.
- **API**: the task runs on demand when you send an HTTP POST to the task's own endpoint with a bearer token.
- **GitHub**: the task runs automatically in response to repository events such as pull requests or releases.

A cloud scheduled task, formerly called a routine, is a saved prompt plus repositories and connectors that Claude Code runs automatically. The feature is in research preview, so its behavior, limits, and API surface may change.